# Post-incident review: a hard-coded thinking setting meets a model change

*An illustrative case.*

**Background.** An order-status assistant called the Messages API through the Python SDK. It ran on Claude Haiku 5.5 with `thinking={"type": "disabled"}`, which makes that model answer without reasoning, and it had one lookup tool.

**What happened.** The team trialed Claude Sonnet 5.6 and changed only the model. Requests failed. Claude Sonnet 5.6 always thinks, and code that turns off thinking doesn't work on a model of that kind.

**A second finding.** Logs from the Claude Haiku 5.5 period showed a few replies where the lookup was never made and others where the tool call appeared as plain text. Both are known risks with thinking off: a needed call can be skipped or written out as text.

**Actions.**

1. Use low effort as the default speed control. It works on models that allow thinking off and on models that always think, and it leaves room for reasoning on the rare hard request. The move to Claude Sonnet 5.6 starts at `low` effort.
2. Wherever thinking off remains, check support through the Models API first:

```python
client = anthropic.Anthropic()

model = client.models.retrieve("claude-haiku-5-5")

if model.capabilities:
    types = model.capabilities.thinking.types
    can_disable = types.disabled.supported
    can_between_tools = types.between_tools.supported
```

3. Update the plan for a later Managed Agents version. That product keeps thinking on at all times, so the setting can't carry over, and the team will lower effort on the agent's model. Turning off thinking exists only on the Messages API, at `/v1/messages` with `thinking`, and only for select models.